**I launch Claude Code with `--plugin-dir ./my-plugin`. Does it copy my folder into the plugin cache somewhere? I can't find a copy.**

No copy is made. Claude Code loads a `--plugin-dir` plugin in place, straight from its directory on your machine. Skills-directory plugins, the ones kept under `~/.claude/skills/` or `.claude/skills/`, are treated the same way: the directory you maintain is the directory that loads.

Archives take one extra step. If you give `--plugin-dir` a `.zip` file, or supply an archive with `--plugin-url`, Claude Code first extracts it into a session temp directory and loads the plugin from the extracted files.